Colour and bold have one job on an extra hillclimb results page: they mark score changes that clear noise. This static HTML page is built beyond `report.html` during an eval hillclimb, in which a Claude app is changed round by round and rescored. A change that fails to clear noise gets no emphasis. Each score also has its qualifier right next to it, either its interval or the words "within noise".